**Q: Claude Code says I hit my "team's shared budget". Which team does it mean, and who can fix it?**

It refers to a pooled budget that an admin assigned to a group you belong to. Your request needed usage credits, and that pooled budget is the limit that blocked it. The message doesn't name the group, so you can't identify it from the error text alone:

```text
You've hit your team's shared budget · ask your admin to raise it at https://claude.ai/admin-settings/usage
```

As the message says, ask your admin to raise it at that address. On Team and Enterprise plans, running `/usage-credits` in Claude Code sends the request to your admin for you.